**How to require a plugin for one group in Claude Desktop 3P**

A permission policy in the Enterprise Admin Console holds the settings that differ for one group. Its **Installation by plugin** tables change how single plugins install for that group, without a copy of the plugin's marketplace in the policy.

**Before you start:** update every device to Claude Desktop 20.3155.0 or later. An earlier version adds no plugins at all from a marketplace that has such a level.

1. Open the group's policy under **Organization settings > People > Permission policies**.
2. Go to the policy's **Plugin marketplaces**, and make sure that **Also include the organization’s marketplaces** is selected. The tables are there only while it is.
3. Find the table for the marketplace. There is one for each organization-wide marketplace that the policy doesn't list itself, so a marketplace that you copied into the policy has none.
4. Enter the plugin's name from `marketplace.json`.
5. Choose its level, such as **Required**.

Plugins that you don't enter keep their organization-wide level.

**Users in several groups.** When the tables of a user's groups give one plugin different levels, the first level in this order applies:

1. **Required**
2. **Added by default**
3. **Available**
4. **Not available**

A plugin marked **Not available** for one group and **Available** for another is therefore **Available** to someone in both.

**Check the marketplace name too.** While `marketplace.json` is open, confirm that the marketplace's `name` differs from that of your other marketplaces. Claude Desktop installs only one marketplace of each name.